**We run the self-hosted Agent Proxy on a VM now and in Kubernetes soon. I edit the systemd service file directly. Is a restart enough, and what's the equivalent on the cluster?**

On the VM, a direct edit to the service file needs one more step: run `sudo systemctl daemon-reload` first, and restart the proxy after that.

In Kubernetes, the proxy's settings are environment variables in the pod spec's `env` field. Edit the value there, roll out the changed pod spec, and wait for the rollout. On either platform, a runner can exit and interrupt its sessions if the proxy is down for longer than the runner's lease.